The use-case-triage skill in Anthropic's ai-governance-legal plugin (claude-for-legal repository) gives three examples of cross-jurisdiction conflicts for Claude to flag. In the first, a use case is APPROVED under US law but triggers an EU AI Act Article 27 FRIA if EU residents are affected. In the second, it is standard tier under the team's governance framework, but NYC LL144 requires a bias audit if it is used for hiring decisions affecting NYC residents. In the third, it is low risk under the Australian AI Ethics Framework but may be high-risk under the Colorado AI Act if Colorado residents are affected.